**Worked example: one conversation with the ClickHouse Claude Code plugin**

This illustration follows an engineer who works in Claude Code with the ClickHouse plugin, which connects Claude to a user's ClickHouse Cloud databases. Each request is phrased in ordinary language, because the plugin's marketplace listing describes its tasks as done "all through natural conversation."

The engineer begins by getting oriented and asks, "Which organizations and services can I see?" Organizations and services are two of the four things that the plugin lets a user browse. The other two are databases and table schemas, so the next request is, "List the databases, and show me the schema of this table." A schema describes how a table is structured.

Knowing the structure, the engineer asks an analytical question about the data in that table. This step uses the plugin's SQL capability, under which queries run against the user's data are read-only.

The conversation then turns from data to operations, where the plugin offers three tasks. "How do the backups for this service look?" draws on monitoring of service backups. "What are our billing costs?" draws on the billing review. "Show me the ClickPipe configuration" draws on the ability to inspect ClickPipe configurations.

By the end, the engineer has browsed organizations, services, databases and a table schema, has run a read-only query, and has checked backups, costs and ClickPipe settings through the same plugin.